**Why changing a sampling option alters nothing in a C# chat client**

A developer who edits `ChatOptions.TopP`, `ChatOptions.TopK`, or `ChatOptions.Temperature` and expects it to take effect should check the SDK version and the way the client was obtained. With the `Anthropic` package at version 13.0.0, built for Claude API version `2026-10-21`, all three settings are disregarded by any `IChatClient` that comes from `AsIChatClient()`.